**Q: Once an offering on Claude is classed as non-promptable, that label sticks even if a bypass shows up later, doesn't it?**

It doesn't stick automatically. Non-promptable status on Claude Platform rests on limits your product enforces, and fixing gaps in those limits is one of the guardrails that keeps them working. When you discover a bypass, fix it. If you can't fix the gap promptly, treat the offering as promptable. Suppose customers of a furniture finder learn to pull free-form essays from Claude and the repair needs a long rebuild: that offering should be handled as promptable. "Requirements for promptable and non-promptable offerings" lists what a promptable offering requires.